# Before, during and after: a HIPAA readiness timeline for Claude Platform on AWS

Turning on HIPAA readiness for Claude Platform on AWS cannot be undone, so the order of steps matters. The setting is enabled in the Claude Console, from a card named **HIPAA compliance**.

**Well ahead of time**

1. Accept a private offer for Claude Platform on AWS. The offer must be active, and the card can take a day or more to show up after acceptance.
2. Confirm that the organization has no Zero Data Retention (ZDR) arrangement. If it has one, create a separate organization in another AWS account and give that organization its own active private offer.
3. Read the feature eligibility table and the list of what HIPAA readiness does not cover.

**On the day**

4. Sign in to the Claude Console with the Admin role.
5. Decide whether a second person should receive the acceptance record for Anthropic's Business Associate Agreement (BAA). The record goes to the email address entered during account setup. One additional address in the same domain can be entered, and only before accepting. An account setup address at a public email provider rules this out.
6. Accept the BAA, knowing that the result covers the entire organization and that no administrator can disable it later.

**Afterward**

7. If any workspace has a customer-managed encryption key, Anthropic might not email the record. Download the BAA from the card in that case.

HIPAA readiness enabled in another Anthropic organization does not transfer to this one. When the requirements aren't met, or the card never appears, contact the Anthropic account representative or the Anthropic sales team.